A stylist at a small clothing boutique has photos of a new outfit and wants them to move, with nobody talking. Her message to Claude asks for an "OOTD reveal" with a "Pinterest aesthetic".

The QuickDesign CLI skill, which guides Claude in producing videos with the `quickdesign` command-line tool, reads that wording as a clear request for a silent video. Its list of strong signals toward silent includes "OOTD reveal", "motion only", "no audio", "B-roll" and "Pinterest aesthetic", along with any request for a reel that animates static images. When one of these appears, Claude goes ahead with the silent format and does not ask her to choose between spoken and silent. That question, posed through the `AskUserQuestion` tool, is reserved for ambiguous briefs such as a plain "UGC video", "promo video" or "ad video".